An architecture firm keeps its drawing-review agent on a server in the office, behind a strict outbound firewall. The agent nevertheless cites a building-products blog that the firewall blocks.

A `self_hosted` environment in Claude Managed Agents means the firm's worker runs the file and bash tools. `web_search` and `web_fetch` stay on Anthropic's servers in every environment type, and a self-hosted environment does not limit what they reach. The control that works here is `allowed_domains` or `blocked_domains` on the tool's `configs` entry:

```json
{
  "type": "agent_toolset_20260401",
  "default_config": { "permission_policy": { "type": "auto" } },
  "configs": [
    { "type": "web_search", "name": "web_search", "enabled": true,
      "blocked_domains": ["blog.example.com"] },
    { "type": "web_fetch", "name": "web_fetch", "enabled": true,
      "blocked_domains": ["blog.example.com"] }
  ]
}
```

Each tool has its own list, so the host appears twice. One entry never holds both kinds of list.